**Compliance API scope in Claude for Government**

The Compliance API is the server-side record in Claude for Government for identity events and configuration events. Its scope stops there: tool calls are never recorded in it, and neither is conversation content. For Claude Desktop, prompts, responses, and tool activity from Chat and Cowork are written instead to a local audit log on the user's disk.